**The setup token and its part in tunnel repairs**

A setup token is a credential that setup for a Claude Enterprise MCP tunnel can need, for example to add its certificate authority (CA) to the tunnel. If setup needs one and has none that is valid, follow "Run setup with a new token" in place of a plain rerun. After setup passes, finish whatever install or procedure it interrupted. With nothing interrupted, check whether to switch to a CA that setup added.